**Claude Tag and attempts to redirect a connector task**

Claude Tag, Claude working in Slack, can run a member's task with that member's personal connectors, the tools on their own claude.ai account. Another person might post in the task's thread telling Claude to change course or to share what it found. Two things apply to a message like that. It can't use the member's connectors, and Claude is designed not to let it redirect the task. Direction for the task is meant to come from the member who requested it.